**Can I keep Claude Code's auto memory somewhere other than under ~/.claude/projects?**

Yes. Claude Code normally stores auto memory in a per-project folder, `~/.claude/projects/<project>/memory/`. The `autoMemoryDirectory` setting replaces that default with a directory you choose. Its value is a string, and the path must either be absolute or begin with `~/`:

```json
{
  "autoMemoryDirectory": "~/my-memory-dir"
}
```

Leave the key out and Claude Code keeps using the per-project location. You can put it in user, project, local or managed settings. If you place it in project or local settings, though, Claude Code honors it only under the workspace trust rule that also governs hooks.